# On-Call Kit rollout in order: from a local session to the end of the shadow period

Anthropic's On-Call Kit (anthropics/oncall-kit) puts Claude in a team's incident channel through Claude Tag, which is @Claude in Slack. The kit's TAG-SETUP.md fixes where Claude Tag provisioning falls in the sequence.

**Phases 0–3.** These can run from a local Claude Code session in the repo, before Claude Tag is provisioned at all. Phase 0 reminds the user to work through TAG-SETUP.md, which lists the self-service tasks, the Owner-only tasks and the request to send the Claude org Owner.

**Before Phase 4.** The Owner attaches connections to Claude Tag's access bundle, the service-account credentials of its identity. The minimum is the metrics source, the log store and the code host; the pager is optional. The code host connection includes the kit's repo so that Claude can read its playbooks. All credentials start read-only.

**The Phase 4 gate.** Two checks are made from the on-call channel:

```
@Claude what can you access from this channel?
@Claude read ONCALL.md from {{repo}}
```

The first answer should match what the admin attached. If Claude can read the repo, the gate passes and routines can be installed. A failure of either check means the bundle lacks that piece, and the admin is told only about that gap.

**The two-week shadow period.** As the kit's template admin message describes it, Claude only posts drafts to a review channel while humans run on-call as usual. The team and the Owner review the period together, and paging stays off until after it. The message calls the kit propose-only, with everything read-only.